**manage-poptin-popups**

`manage-poptin-popups` is a skill in "Email Marketing & Pop Ups - Poptin", the Poptin plugin in the Claude marketplace. It inspects and manages existing Poptin popups and embedded forms. Supported actions include renaming, pausing, resuming, changing domains and deleting. The skill's description also says to use it to explain the current limits on popup creation and design.